**Q: I assumed "Performance Discernment" in the AI Fluency framework was about scoring how good the AI's answers are. Is that right?**

No, the quality of the answers belongs to Product Discernment. In the AI Fluency framework, taught in Claude Academy's AI Fluency Framework Foundations course, Performance Discernment evaluates how the AI behaves within the collaboration process itself. That includes whether its communication style is effective for your needs. The word "performance" here refers to the AI's behavior during the interaction with you. When you ask yourself whether the way Claude is communicating in a conversation works for you, you are applying Performance Discernment.